Months after its author left a library-catalog vendor, an abandoned tagging bot is still calling Claude. The maintainer who found it assumed that removing the author from the Claude Console organization had cut it off long ago.

The bot uses a service account key. A service account (ID format `svac_...`) is a non-human identity, and the key acts as that identity, not as the person who created it. Removing the creating user from the organization leaves such a key working. Archiving the service account is what makes the key stop.

To retire the bot's access, the maintainer archives its service account, after confirming that no live job relies on a key from the same account. If the team manages service accounts through the Admin API, those endpoints accept only an access token with the `org:admin` scope, sent in the `authorization: Bearer` header.